**Does my old API pin still count as an API pin?**

*Our pipeline pinned an organization-owned plugin through the Claude Enterprise Plugins API before November 8, 2026, and we haven't touched it since. We're protected from claude.ai edits going live, right?*

Don't count on it. Treat any pin set through the Plugins API before November 8, 2026, as though it had been set in claude.ai. That matters because, under a claude.ai pin, a version an administrator saves in claude.ai might become the served version without anyone choosing it, if the newest version before the save was the served one or one waiting on its content scan.

Replace the old pin by setting the version you want served through the API, with `POST /v1/organizations/plugins/{plugin_id}`. The version already being served is a valid choice.